**`while True` retries in the Managed Agents tool loop have no cap (Python)**

`while True` surrounds both the send and the stream connection in the Claude Managed Agents reference loop, with no attempt counter. For 408, 409, 429 and 5xx, a failed `sessions.events.send` repeats every 10 seconds and a failed stream reconnects after 1 second. An `APIError` lacking a status gets the same treatment, since it counts as 500:

```python
status = getattr(error, "status_code", None) or 500
```

These loops sit on top of the SDK's own retries, set by `AsyncAnthropic(max_retries=10)`. The code uses the beta sessions API on Python 3.11+ with `anthropic` 2.19.0+.